**One redirect URI, two possible outcomes**

Whether a user approves or declines an app, their browser ends up at the same address: the redirect URI. Sign in with Claude (beta) signals the outcome in the query string. A refusal looks like this:

```text
https://app.example.com/claude/callback?error=access_denied&error_description=the+user+declined+the+request&iss=https%3A%2F%2Fidentity.anthropic.com%2Fusers&state=RANDOM_STATE
```

An approval swaps the two error fields for a one-time value that the back end later exchanges for an ID token. `auth.claude.com` sends `iss` and `state` in both cases, and the one-time value arrives in the parameter named `code`.